The team-level context repository kept by Sejal Parikh's team at HubSpot gathers customer insights, decisions, data analysis, RFCs and key Slack threads in one place. Parikh, a Staff Product Manager, described it while discussing the team's Claude Cowork routines: any teammate or any agent can pull from the same material instead of redoing the research. She also advised running agents in parallel for the heavy lifting, saying it saves time and keeps your own context window clean.